Auto mode in Claude Code approves tool calls within a single turn. On its own it doesn't start a new turn, so Claude stops once it judges the work done. `/goal` adds a separate evaluator that checks your completion condition after every turn, which means a fresh model decides completion in place of the one doing the work. The two features are complementary: auto mode removes per-tool prompts, and `/goal` removes per-turn prompts.